When Claude works in a Slack conversation, more gets recorded than its replies. Data pulled from a connected tool, results of a Slack search, and messages read in channels Claude belongs to are all captured. So are attached files, the messages shown to Claude and who sent them, the earlier wording of messages edited afterward, and each thing Claude said or did. Anthropic keeps this record for a single thread, channel, or direct message, and Claude Tag calls it a session transcript.